**A three-day usage pull that stops after one day**

Marisol, a backend developer, asks Anthropic's Usage & Cost Admin API for three days of hourly Claude API token counts with `"limit": 24`. She gets back only 24 time buckets. Nothing is lost: both endpoints, `usage_report/messages` and `cost_report`, return results in pages. When a response's `has_more` field is true, she sends its `next_page` value as the `page` parameter of the next request. She stops when `has_more` is false or `next_page` is empty. The Claude Cookbook's CSV exports also cap the loop at `max_pages = 20`.

In this Python loop, `url` is the endpoint address and `headers` holds her Admin API key:

```python
buckets, next_page, max_pages = [], None, 20
for _ in range(max_pages):
    current_params = params.copy()
    if next_page:
        current_params["page"] = next_page
    response = requests.get(url, headers=headers, params=current_params, timeout=30).json()
    buckets.extend(response.get("data", []))
    if not response.get("has_more", False):
        break
    next_page = response.get("next_page")
    if not next_page:
        break
```